Projects that run PHPStan over code using the Anthropic PHP SDK have a reason to care how they detect Claude's thinking blocks in `$message->content`. Comparing the type string finds them correctly:

```php
if ($block->type === 'thinking') {
    echo $block->thinking;
}
```

Type narrowing for PHPStan, however, comes from testing the class. After importing `Anthropic\Messages\ThinkingBlock`, the condition `$block instanceof ThinkingBlock` detects the same blocks and tells the analyzer what type the variable has.